Two days into a campaign, a tutoring center director sees one ad slightly ahead and wants to declare it the winner and switch off the others. Each ad has a few hundred views and a handful of sign-ups.

The ad-manager skill in Anthropic's Small Business plugin sets a threshold first. After ads run, Claude compares the variants against the minimum volumes in the skill's `diagnostics.md` file: 1,000 impressions and 15 results per variant before naming a winner. Her numbers are below both, so no winner is named yet. Once the volumes are met, the skill tells Claude to say what the winner taught, not just which one won. Its example reads: "the fear-of-July angle beat the price angle by 40%, so lead with consequence, not discount, in the next round."